**Creating a named Git worktree with one line in Claude Code**

Making a Git worktree called "develop", that is, a separate folder holding a full copy of the project on its own branch, can be reduced to a single line in Claude Code:

```text
/project:create_worktree develop
```

Swap the last word for `feature_a` and the new worktree is named "feature_a". This works once a prompt file, `create_worktree.md`, has been placed in `.claude/commands` with `$ARGUMENTS` standing in for the name. That file is what defines the custom command `/project:create_worktree`.